**I planned to send `"status": "disabled"` to switch an API key off via the Claude API. Is that the right value?**

No, `"disabled"` is not an accepted value. On the Update API Key endpoint, `POST /v1/organizations/api_keys/{api_key_id}`, the `status` body parameter sets the key's status and takes one of three strings: `"active"`, `"archived"` or `"inactive"`. It can also be null, and because it is optional you may omit it altogether, for example when you only want to rename the key.

This request sets a key to `"inactive"`:

```bash
curl https://api.anthropic.com/v1/organizations/api_keys/$API_KEY_ID \
    -H 'Content-Type: application/json' \
    -H 'anthropic-version: 2026-10-21' \
    -H "Authorization: Bearer $ANTHROPIC_API_KEY" \
    -d '{"status": "inactive"}'
```